An engineering manager, Ana, is compiling a table of which model each of her team's agents uses and how it is configured. For a Claude Managed Agents agent, the Anthropic Terraform provider (public beta) supplies this through the `anthropic_beta_agent` data source. Its `model` attribute holds the model identifier and configuration in four read-only fields. `id` names the model that powers the agent, `effort` says how hard Claude works on each inference call, `inference_geo` gives the geographic region for inference, and `speed` gives the inference speed mode.

```hcl
data "anthropic_beta_agent" "reviewer" {
  agent_id = var.agent_id
}

output "model_id" {
  value = data.anthropic_beta_agent.reviewer.model.id
}
```

The top-level `id` identifies the agent, whereas `model.id` identifies its model, so Ana's table needs the second.